Draft status is one reason a GitHub pull request gets skipped by Claude Code's PR Steward. There are two directions to take when this happens. Marking the pull request ready for review removes the cause. For someone who wants work done on drafts, the relevant PR Steward option is named **Include your draft PRs**.